**Which class prints spans?**

*A workshop organizer asks:* I'm demoing OpenTelemetry tracing with the Anthropic Java SDK on a projector and want the audience to watch spans appear in the terminal. I found `LoggingSpanExporter`, but where does it plug in?

That is the right class: `LoggingSpanExporter` is the exporter that prints each span to the console. It reaches the tracer provider through a span processor. Wrap it in a `SimpleSpanProcessor` and add that processor while building the `SdkTracerProvider`:

```java
var tracerProvider = SdkTracerProvider.builder()
    .addSpanProcessor(SimpleSpanProcessor.create(LoggingSpanExporter.create()))
    .build();
```

Register this provider before the first Claude API call you want the audience to see, and call `tracerProvider.close()` once the demo's calls are finished.